`client.beta.organization.claude_tag.slack_workspaces.list()` is the Python SDK call that returns the Slack workspaces connected to Claude Tag, Claude's teammate role in Slack. It belongs to the Claude Tag API, a beta for Claude Enterprise organizations only. Looping over the result fetches more pages as needed.

```python
client = anthropic.Anthropic()

workspaces = client.beta.organization.claude_tag.slack_workspaces.list()

for workspace in workspaces:
    print(f"{workspace.id}: {workspace.slack.workspace_id}")
```

In the raw JSON response, the workspaces are in a `data` array, and a `next_page` field sits beside that array.